Rosa administers Claude Code settings for a design agency and has a rule that blocks Claude from publishing interactive pages to claude.ai. Then she notices a second family of tools, with longer names, that seems to do the same job, and she worries that her rule has a gap.

Those are the `mcp__claude-artifacts__*` tools, which publish, update and read artifacts. An artifact is a private, interactive page on claude.ai. Her rule still holds if it is bare, meaning the tool name written without parentheses:

```
Artifact
```

A bare `Artifact` deny or ask rule still applies when Claude calls the `mcp__claude-artifacts__*` tools instead of the `Artifact` tool. With that entry in `permissions.deny`, Rosa does not need a second rule for them.